A community radio station transcribes and summarizes its call-in shows with Claude. Its volunteer developer built a counter that adds up tokens and switches the feature off near the budget, but the counter resets whenever the server restarts.

Claude Platform on AWS has built-in monthly spend limits. With the Admin role, she opens `platform.claude.com/spending/spend-limits` in the Claude Console and sets a limit below the usage tier's cap, in US dollars at list prices, for the organization or for a single workspace. When usage reaches it, requests fail with HTTP 400 until the limit is raised or removed, or until 00:00 UTC on the first day of the next month. The stop isn't exact: spend can take about 2 hours to reflect recent usage, so usage can pass the limit (or the tier cap) first, and that overshoot is billed.